**My understanding is that an admin can pick which model people start on in Claude Enterprise, and that it covers Claude Code as well as chat. Do I have that right?**

You do. Model defaults and entitlements, which Anthropic announced for Claude Enterprise on July 2, 2026, let admins set which Claude model new conversations start with across chat, Cowork and Claude Code. Anthropic's stated aim is that routine work doesn't necessarily default to the most expensive option. A second control concerns availability: admins decide which models are available to specific roles or across the entire organization. The default determines where a new conversation begins, while entitlements determine which models a given role can use at all.